Oren, an external reviewer, is handed a report comparing a client's TRES Finance balances with DeBank. He asks how the tool decided that a row on one side was the same token as a row on the other, and whether letter case in addresses could break the pairing.

The report's origin is the tres-asset-balance-validation skill in the TRES Finance plugin for Claude Code. It matches regular assets in three tiers, most specific first: contract plus chain, then symbol plus chain, then symbol only.

The first tier is the best and most precise. It compares the TRES field `asset.contract.identifier`, the token's contract address, with the DeBank token `id`, on the same chain. Both values are lowercased, so case differences do not prevent a match. The two symbol-based tiers follow it in the order and serve native tokens, which have no contract.